An agent with the default toolset can run on a self-hosted Claude Managed Agents server with part of that toolset missing and no error to tell you. The gap is more visible for an agent that explicitly names one of the missing tools and keeps it on, because the server won't save it. Both symptoms appear as long as the server setting for web tools hasn't been set up.